Halfway through her ninth nearly identical email to an outside firm, Dana, a deputy general counsel, asks herself why this chore is worth handing off at all.

The oc-status skill in the litigation-legal plugin, part of Anthropic's GitHub repository anthropics/claude-for-legal, gives its own rationale. It calls writing the same status-request email to outside counsel every week across 5–15 matters "mechanical cognitive tax." Three things stay consistent, according to the skill. The content is the same for each matter: status, decisions pending, and a budget check. The audience is the same: the lead partner at the outside firm. The tone is the same: the house style for directives to outside counsel.

Because so little changes, the skill drafts all the emails when Dana runs `/litigation-legal:oc-status`. Her part remains reviewing each one and sending it.